**"Downgrade" is defined by readability**

"Downgrade", in preserved thinking on Claude Platform, means moving a conversation to a model that cannot read the `thinking` blocks of the model used before. Examples:

- Claude Fable 5.1 to Claude Opus 5
- Claude Fable 5.1 to Claude Fable 5
- Claude Fable 5.1 to Claude Opus 5.5
- Claude Opus 5.5 to Claude Sonnet 5.5

In each case the unreadable blocks are dropped with reason `model_binding_mismatch`. The status is 200 whether `prefix_mismatch_behavior` is `"error"` or `"drop_block"`.